**Identical requests, zero cache reads. What should I check?**

*Claude API, `cache_control` set, prompts identical, `cache_read_input_tokens` is 0. Ideas?*

Two basic conditions of prompt caching are worth ruling out.

**Timing.** A cache entry has a lifetime, 5 minutes by default. Confirm that the follow-up call arrives inside that window. If your calls are spaced further apart, a 1-hour duration is offered at additional cost by adding `"ttl": "1h"` to `cache_control`.

**Size.** The content you cache must reach a minimum number of tokens. Check the minimum that applies to your particular model and platform, and validate that the prefix you are caching is at least that long. Setting `cache_control` alone does not satisfy this requirement.